**Q: Our logs and other data live in Elastic Cloud Serverless. Is there a way to ask Claude about that data in plain English?**

Yes. The Claude marketplace lists a plugin called Elastic Cloud Serverless, which connects Claude to your Elastic Cloud Serverless project. Once connected, you can search and analyze the data in that project using natural language. The listing carries the tagline "Search, Observe, and Protect your Elasticsearch Data," and it offers an "Add to Claude" link. The connection described is specifically to an Elastic Cloud Serverless project, which is the setup you have.